A museum in Munich streams guided talks on its website. The web editor finds the meeting screen cluttered with buttons that visitors never need, and she wants it displayed in German. The talks run in the Zoom Meeting SDK Web Client View, which offers the standard full-page Zoom interface through the global `ZoomMtg` object.

The Client View skill in the Zoom plugin for Claude lists these UI control methods:

```javascript
ZoomMtg.showMeetingHeader({ show: true });
ZoomMtg.showInviteFunction({ show: true });
ZoomMtg.showJoinAudioFunction({ show: true });
ZoomMtg.showCalloutFunction({ show: true });

ZoomMtg.reRender({ lang: 'de-DE' });
```

In order, the first four govern the meeting header, the invite button, the join audio button and the callout button. Passing `show: true` displays the element, and `false` hides it. `reRender` re-renders the interface with new options, such as `lang: 'de-DE'` for German.